**The `--model` flag in Claude Code**

`--model` is a flag for the `claude` command that selects a Claude model for the current terminal session only. Open a fresh terminal session, then start Claude Code with the flag followed by the model ID. The flag applies to terminal sessions. The first command below starts Claude Code on Opus 5.5, and the second starts it on Haiku 4.5.

```bash
claude --model claude-opus-5-5
claude --model claude-haiku-4-5-20251001
```